**Q: When our fallback moves a chat to another Claude model, do thinking blocks it can't read cost money or cause errors?**

They aren't billed, and they have not produced a 400 in any test to date. With preserved thinking on the Claude API (Claude Fable 5.1 and Claude Sonnet 5.5 are among the models that have it), each `thinking` block is tied to the model that produced it. If the conversation moves to a model that cannot read an earlier block, the response lists a `model_binding_mismatch` entry. That outcome is expected and is not a sign of a bug in your harness. The reasoning in those blocks is gone all the same, so state the count in your reports next to the prefix breaks (`prefix_binding_mismatch`, caused by edited history), as a separate figure.